**`max_tokens` and the non-streaming refusal in Claude SDKs**

A large `max_tokens` on a call that doesn't stream can be turned down by the Claude SDK itself. The reason is duration: the SDK can refuse a request that could run longer than 10 minutes without streaming, and the threshold is listed separately for each SDK. The fix keeps the large value. Make the request a streaming one, then use the SDK's helper to collect the final message.